The `source` object inside an `image` content block tells the Claude API where the picture comes from. Its `type` takes one of three values, shown here as Python dictionaries:

```python
{"type": "base64", "media_type": "image/png", "data": image_data}
{"type": "url", "url": "https://platform.claude.com/docs/images/vision-example.jpg"}
{"type": "file", "file_id": file_upload.id}
```

The first embeds an encoded image (`image_data`) in the request body, the second points to an image hosted online, and the third uses an ID returned by a Files API upload (`file_upload`). Amazon Bedrock and Claude Models on Google Cloud (Google managed) offer only base64.